Aisha made a tiny unit converter for lab technicians. It is three fields tall and looks lost when enlarged. She never configured anything about sizes and wonders why Claude treats it as something that can grow.

The cause is a default in how Claude handles an MCP App view, one rendered instance of the app's UI. When the view passes no `availableDisplayModes` list to the MCP Apps SDK's `App` constructor, Claude treats it as supporting both `inline` (in the conversation) and `fullscreen` (the side panel or full screen). To keep the converter in the chat, Aisha passes a list without `fullscreen` as the second argument in TypeScript:

```ts
{ availableDisplayModes: ["inline"] }
```

With a list that lacks `fullscreen`, or with an empty list, Claude shows no expand button above the view and doesn't automatically move the view out of the conversation.